**Q: When I read a Claude Tag Slack channel with inherited values included, I'm assuming I should look at `sources`, not at null checks, to see which values the channel set itself. Is that the right approach?**

Yes. In Anthropic's beta Organization API, both Get Slack Channel (`GET /v1/organizations/claude_tag/slack_channels/{id}`) and Get Slack Workspace (`GET /v1/organizations/claude_tag/slack_workspaces/{id}`) return a `sources` field that names the settings level each value comes from. The field does this whether or not you pass `include_inherited=true`, the option that makes `settings` show what applies after inheritance. For a channel, the way to distinguish its own value from an inherited one is to read the value's source; whether the value is null is not the test.